A bakery chain's ordering agent is moving onto Kubernetes. In the old setup, a role named `schema_owner` ran `migrate`, the servers connected as `agent_app`, and the environment carried `CMA_STORE__MIGRATE_GRANT_TO=agent_app`. The developer wonders how to carry that line over.

That variable is `store.migrate_grant_to` on a self-hosted Claude Managed Agents server. It names the database role that the servers use when a different role runs `migrate`, and each migration then grants the servers' role the privileges it needs. It has no default and applies only with `store.backend: postgres`.

Kubernetes deployments don't use that setting. They set the Helm chart's `migrate.grantTo` value in its place, so the developer gives `migrate.grantTo` the value `agent_app`. In either place, the name is the servers' role, `agent_app`, and never the role that performs the migration.